**How do I pass Workload Identity Federation settings directly in code with the Anthropic Python SDK, without environment variables?**

Give the client a `WorkloadIdentityCredentials` object through `credentials`. `IdentityTokenFile` points at the file holding your identity provider's JWT, and the other arguments carry the federation rule, organization, service account and workspace IDs. Swap the placeholders for your own values.

```python
from anthropic import Anthropic, WorkloadIdentityCredentials, IdentityTokenFile

client = Anthropic(
    credentials=WorkloadIdentityCredentials(
        identity_token_provider=IdentityTokenFile(
            "/var/run/secrets/anthropic.com/token"
        ),
        federation_rule_id="fdrl_...",
        organization_id="00000000-0000-0000-0000-000000000000",
        service_account_id="svac_...",
        workspace_id="wrkspc_...",
    ),
)

message = client.messages.create(
    model="claude-opus-5-6",
    max_tokens=1024,
    messages=[{"role": "user", "content": "Hello, Claude"}],
)
print(next(block.text for block in message.content if block.type == "text"))
```

The call to `claude-opus-5-6` is an ordinary Claude API request with no API key involved. Behind it, the SDK exchanges the JWT for an Anthropic token and refreshes that token.